**I assumed Popcorn was purely for outgoing calls. Does it do anything about people who ring me?**

It handles incoming calls too. According to Popcorn's listing in the Claude marketplace, the Popcorn Assistant, which places calls once your phone number is connected to Claude, also screens spam and takes messages. Afterward you can go through what came in by talking to Claude. The listing names three things you can do: ask what a caller said, find a detail in a transcript, or catch up on follow-ups from the week. One of its suggested prompts is "Who called while I was on my flight, and what did they need?"